**`GET /v1/agents/{id}/versions` returns a list, so I granted `ListAgents` on Claude Platform on AWS. Wrong action?**

Yes, that route belongs to `GetAgent`. `ListAgents` authorizes just the top-level `GET /v1/agents`. The two IAM actions divide the agent read routes like this:

| Action | Routes |
| --- | --- |
| `ListAgents` | `GET /v1/agents` |
| `GetAgent` | `GET /v1/agents/{id}` and `GET /v1/agents/{id}/versions` |

Grant `aws-external-anthropic:GetAgent` and the role is authorized for an agent's versions as well as the agent itself. Keep `ListAgents` only if the role also needs to enumerate agents.